Visitors to a science museum watch replies from a handheld exhibit guide appear live as Claude Fable 5.2 writes them. Between galleries, the app repeats its last call with no output to keep the exhibit notes cheap, and that call is rejected. The developer hesitates to change any setting, fearing a mismatch with the stored prompt.

The rejection occurs because `stream: true` can't be combined with `max_tokens: 0`. Prompt caching matches the bytes of the rendered prefix (tools, system, messages), and streaming is a transport option outside that prefix. Dropping it for this one request costs nothing on Claude Fable 5.2 or Claude Fable 5.1:

```json
"max_tokens": 0,
"stream": false
```

The keep-alive still refreshes the same cache entry, and visitor-facing requests keep streaming. Structured outputs and Message Batches have no such fix, so they use the 1-hour TTL.